A newsroom research tool in Ruby returns big batches of archive articles to Claude, and the developer wants them cached for the API calls that come after.

Prompt caching can be added through the beta tool runner in the Claude Ruby SDK, which runs tools and appends their results itself. After each `next_message`, the results are the last entry in `runner.params[:messages]`. With `runner` created by `client.beta.messages.tool_runner`, step through it manually:

```ruby
loop do
  message = runner.next_message
  break unless message

  last = runner.params[:messages].last

  if last && last[:role] == :user && last[:content].is_a?(Array)
    last[:content].each do |block|
      if block[:type] == :tool_result
        block[:cache_control] = {type: "ephemeral"}
      end
    end
  end

  break if message.stop_reason != :tool_use
end
```

The checks restrict edits to user-role messages with array content. The loop stops on a nil message or any stop reason other than `:tool_use`.